Mei generated a long-lived credential for a headless server, closed the terminal, and then searched her home directory for the file it must have been written to. There is no such file.

Claude Code's `claude setup-token` command, which creates a one-year OAuth token for places without browser login, doesn't store its result. It works like this:

1. It opens the same browser authorization flow that `/login` uses.
2. After access is approved in the browser, the token prints to the terminal.
3. Nothing is saved anywhere.

Copying the token is Mei's job. She runs the command where she has a browser, copies the printed value, and sets it as the `CLAUDE_CODE_OAUTH_TOKEN` environment variable wherever Claude Code should authenticate, in this case the server:

```bash
export CLAUDE_CODE_OAUTH_TOKEN=your-token
```